**Q: I'm new to this and mostly care about individual loans and the news around them. Does the Morningstar Credit Analytics connector give Claude anything for that, or is it all deals?**

It goes beyond deals. The Morningstar Credit Analytics listing in the Claude marketplace includes three loan tools, named LoanSearch, LoanDetails and LoanModeUi. Two more tools have "newsflash" in their names: get_newsflash_for_loan and newsflash_search. The spelling differs between the groups, since the loan tools use capitalized words run together while the newsflash tools are lowercase with underscores. All five appear in the same tool list as deal tools such as DealLoans and DealTopLoansSummary.